# Briefing: productivity and relevance results reported for Tome

**Subject.** Tome's AI sales assistant uses Claude to research target accounts, the companies that sales reps want to win. This briefing summarizes the benefits described in Anthropic's customer case study on Tome.

**Headline results.** The case study says that with Claude, Tome enables sales reps to save hours researching accounts daily, to improve conversion rates for emails and calls, and to generate more qualified pipeline, meaning more well-matched prospective deals. It states these results without percentages.

**The manual baseline.** Ves Stoyanov, Head of AI at Tome, put the cost of doing the research by hand at "in the order of a few hours" when it is carried out at the depth a rep would use for important clients. That research covers the owners' strategic priorities and initiatives, the product's relation to them, and the usual approaches to potential clients.

**Speed.** Automating the research process lets reps engage accounts faster. "Time savings is huge," noted Tome executive Sarin Devraj. Tome expected to improve key sales metrics such as emails sent, calls made and conversion rates; this was stated as an expectation.

**Relevance.** The case study ranks relevance above speed. Claude's insights allow reps to reach out with messaging that speaks to an account's most pressing priorities. Devraj gave the reasoning: "At the end of the day, what signals whether a company needs your product is their overall strategic initiatives happening at that business."